**`getTeamChildTeams`, `getTeamParentTeams` and `moveTeam`**

These three operations of the Zoom Contact Center API concern the parent-child relationships between teams. `getTeamChildTeams` lists a team's child teams with a GET request on its `children` path. `getTeamParentTeams` lists its parent teams with a GET request on its `parents` path. `moveTeam` moves a team and uses PATCH on the `move` path. All appear under the Teams tag in the Zoom plugin's Contact Center endpoint inventory.

```
GET   /contact_center/teams/{teamId}/children
GET   /contact_center/teams/{teamId}/parents
PATCH /contact_center/teams/{teamId}/move
```